# Questions and Answers: Zoom SDK Download Size on iOS and Android

**Where does this advice come from?**
It comes from the SDK Size Optimization guide in the Zoom plugin for Claude, located at `partner-built/zoom-plugin` in Anthropic's knowledge-work-plugins GitHub repository. The guide gathers Zoom-recommended techniques from Zoom's developer forum and blog for keeping apps smaller when they integrate the Meeting SDK or Video SDK on iOS and Android, and it lists `zoom-meeting-sdk` and `zoom-video-sdk` as the skills needed.

**Can each user download only the code for their own device?**
Yes, both stores can arrange that. On iOS, App Store App Thinning sends each device just the architecture slice it needs, automatically and without manual setup, when the app is distributed through the App Store. Xcode shows the outcome under Window → Organizer → Archives → App Thinning Report. On Android, an app published to the Play Store as an Android App Bundle (AAB) lets Google Play generate device-specific APKs (app packages) automatically, using this Gradle setting:

```gradle
android {
    bundle {
        abi {
            enableSplit = true
        }
    }
}
```

**Which Android architectures matter?**
The guide says most modern devices, those from 2017 onward, use `arm64-v8a`. Include `armeabi-v7a` only when older 32-bit devices have to be supported.

**Will Android Dynamic Feature Modules help?**
No. According to the guide, Zoom has confirmed that it does not support them. The symptoms are resource linking errors and a `Resources$NotFoundException` at runtime, and community workarounds are unsupported and may break.